Claude Sonnet 5 is priced at $2 per million input tokens and $10 per million output tokens. These rates began as the model's introductory pricing. On August 10, 2026, Anthropic announced in the Claude changelog that the introductory pricing had become the standard price, in an entry titled "Claude Sonnet 5 introductory pricing is now the standard price." The announcement left both the input rate and the output rate where they already were.